**Whom to ask for Claude Tag credentials**

The person to contact when an integration needs to manage Claude Tag in Slack is the primary owner of the Claude Enterprise organization. That owner opens https://claude.ai/admin-settings/api-access, reached in claude.ai through **Organization settings > API**, and creates the key there. Generating one in the Claude Console is no substitute, since such a key doesn't work with these endpoints. What the owner produces is an Enterprise Admin API key, the credential required by the Claude Tag API, which is in beta and restricted to Claude Enterprise organizations.